Later Learning Commons Knowledge Graph calls in the `k12-lesson-differentiation` skill cannot run without an identifier for the lesson's standard, called `caseIdentifierUUID`. Claude obtains it, along with the standard's `code` and the exact wording of its statement, by resolving the standard first. This resolution step works the same way in every subject. The subject goes in `academicSubject` and the U.S. state goes in `jurisdiction`, each included when known. The tool that performs the lookup is `find_standard_statement`.